Upgrading from `org:billing_attribution`, the deprecated scope in Linked billing (Claude Platform OAuth, beta), gives a customer their own tokens in three ordered steps:

1. Turn on `billing:attribution` under **Billing**, plus **Offline access**, on the app's **Permissions** tab in the Claude Console.
2. Check that the app has a default workspace.
3. Send the customer through the same approval as when they first linked, asking for `billing:attribution offline_access`.

Step 3 uses the customer's existing user profile, and you don't unlink them beforehand.